In the Claude Enterprise Plugins API, `last_sync_ended_at` marks the finish of a plugin marketplace's latest synchronization attempt, whether that attempt succeeded or failed. One special case applies: a marketplace connected to a repository that has not synchronized yet shows its own creation time in this field. A marketplace that is not synchronized at all shows `null`. A sample value is `2026-09-10T22:15:03Z`.